Coefficient SuperAgent, a business data agent in the Claude marketplace, learns four kinds of context about a company, according to its listing: its systems, its metrics, its business rules and its fiscal calendar. The company's data team can review that context and certify it. The listing gives the aim of this step as having every answer reflect how the business actually operates.